**"Limit of 2 certificates reached" on a Claude Enterprise MCP tunnel**

*Our tunnel has two CAs, but one has already expired. Why can't I add another? An expired certificate shouldn't take up space, should it?*

It still occupies a slot. An MCP tunnel holds a maximum of 2 certificate authorities (CAs), the certificates that sign the server certificate for your proxy. The count covers all CA certificates that haven't been revoked, and expired ones are part of it.

Hitting the cap shows up in one of two ways: claude.ai displays "Limit of 2 certificates reached", or setup fails. Since only revocation takes a CA out of the count, revoke the expired one that you no longer use, and then add the new CA.